**Q: I'm filling in a model dropdown for an internal tool that runs on Claude Platform on AWS. What strings go in it, and is anything on its way out?**

Claude Platform on AWS, the Anthropic-operated platform reached through an AWS account, offers sixteen models in four families:

| Family | Versions | Model IDs |
| --- | --- | --- |
| Claude Fable | 5.2, 5.1, 5 | `claude-fable-5-2`, `claude-fable-5-1`, `claude-fable-5` |
| Claude Opus | 5.6, 5.5, 5, 4.8, 4.7, 4.6, 4.5 | `claude-opus-5-6`, `claude-opus-5-5`, `claude-opus-5`, `claude-opus-4-8`, `claude-opus-4-7`, `claude-opus-4-6`, `claude-opus-4-5` |
| Claude Sonnet | 5.6, 5.5, 5, 4.6 | `claude-sonnet-5-6`, `claude-sonnet-5-5`, `claude-sonnet-5`, `claude-sonnet-4-6` |
| Claude Haiku | 5.5, 4.5 | `claude-haiku-5-5`, `claude-haiku-4-5` |

One entry carries a warning: Claude Opus 4.5 (`claude-opus-4-5`) is deprecated, so flag it that way in your dropdown.